**Memo to a new teammate: what you inherit from a finished claude-api eval**

You asked what exists now that `/claude-api build-eval` has finished on our Claude app, and where to start reading.

There are four things. We have an input set that we reviewed, a grading method that we validated, a script we can run, and a baseline number. The last one comes with a condition you should know. A baseline is the score from running the entire input set on the model we care about. Earlier in the workflow there was a pilot, a trial run used for things like timing. Its results may double as the baseline only when the pilot happened to include every case. Ours used a subset, so the full set was run afterwards, and that run produced the number we quote.

Start with `.claude/hillclimb/<flow>/report.html`, where `<flow>` is the directory for this eval. That file is the deliverable of the workflow. Per-case detail lives there, and every row links to its transcript. You will also notice `results.jsonl`. Treat it as an implementation detail and read results in the report.

Expect the report to look simple at this stage. A variant is a version of the app being measured, and the baseline is the only one we have on disk. In that state the report is purely a viewer for the eval, built around a table of cases. If it was built with `build-report.mjs`, clicking a case takes you to its transcript. If it was built with `build-report-lite.mjs`, you get links to the trace files instead.